`CMA_WORKFLOWS__MAX_OPEN_RUNS` and its settings file key, `workflows.max_open_runs`, limit open dynamic workflow runs per session on a self-hosted Claude Managed Agents server. The default, `10`, is also the maximum, so an operator can lower the value but can't raise it. The minimum is `1`. Once a session has as many open runs as the setting allows, the server refuses to start another run for it.